A tool-calling application needs two things from Claude's responses: the tool calls to run and, at the end, the final text. The Anthropic Java SDK delivers both as content blocks in a beta `BetaMessage`, here named `response`. A Java stream with `flatMap` keeps only the blocks of the wanted kind. For tool calls the accessor is `contentBlock.toolUse()`, and for the answer it is `contentBlock.text()` followed by `textBlock.text()`.

```java
response.content().stream()
    .flatMap(contentBlock -> contentBlock.toolUse().stream())
    .forEach(toolUseBlock -> System.out.println(toolUseBlock.id()));

response.content().stream()
    .flatMap(contentBlock -> contentBlock.text().stream())
    .forEach(textBlock -> System.out.println(textBlock.text()));
```